`hipaa_full_configuration_enabled` is the unified HIPAA configuration setting, which Anthropic's Compliance API reports for Claude Enterprise organizations in the response of `GET /v1/compliance/organizations/{organization_id}/settings`. The same effective settings response gives Claude Enterprise organizations several related entries: Claude Code zero data retention, customer-managed encryption keys (CMEK), US-only inference, and the HIPAA configuration for Claude Code and Cowork. Each one reports whether the arrangement is in place at the organization level.